**data-consolidate: date windows by entity**

In the data-consolidate skill of Claude for Manufacturing, the date window applies by entity and not to every row alike. Narrowing the window scopes activity records only. Open commitments are kept by status, and reference history is kept by a lookback, because later skills need exactly those records. The three kinds and the lookback are defined in `reference/join-keys.md`, under *Date windows by entity*. The report says which kind each tab of the dataset was scoped as.